`REVIEW.md` comes from the pull request's base branch, not the default branch, when that base is a non-default branch protected by a ruleset. Claude Code's Code Review then reads the root file on that branch, the files it includes, and most subdirectory `REVIEW.md` files there. A classic branch protection rule doesn't produce this result, because branches other than the default count as protected only through a qualifying ruleset.